`client.messages().batches().retrieve(batch.id())` fetches the current state of a Claude Message Batches API batch in the Anthropic Java SDK, which makes it the refresh step of a polling loop. The loop runs until the status equals `ENDED`, pausing between checks.

```java
while (!batch.processingStatus().equals(MessageBatch.ProcessingStatus.ENDED)) {
    Thread.sleep(60_000);
    batch = client.messages().batches().retrieve(batch.id());
}
System.out.println("Succeeded: " + batch.requestCounts().succeeded());
```

Once the loop exits, `requestCounts().succeeded()` gives the number of requests that succeeded.